**Holland & Knight, Claude and Everlaw**

Holland & Knight said it was applying Claude's capabilities across many litigation workflows and saw significant potential in realizing them in the right context. The firm said it appreciated that Everlaw was working with Anthropic and offering access to its tool through an MCP, a connection built on the open Model Context Protocol. According to Holland & Knight, Everlaw lets the firm bring the right evidence into that work.